Before writing any application code for a moving company's truck-packing planner, a developer wants to try a prompt from the terminal and read a digest of Claude's reasoning. Escaping nested JSON in the shell is slowing him down.

The `ant` CLI accepts a Messages API request as a YAML heredoc. Under `thinking:`, `type: adaptive` lets Claude determine when and how much to think, and `display: summarized` returns a summary in each `thinking` block, which Claude Opus 5.6 otherwise leaves empty:

```bash
ant messages create <<'YAML'
model: claude-opus-5-6
max_tokens: 16000
thinking:
  type: adaptive
  display: summarized
messages:
  - role: user
    content: Plan a loading order for a three-stop move.
YAML
```

Once the prompt works, it carries over to the Python SDK, where `client.messages.create` takes the same model, `max_tokens=16000`, the messages, and `thinking={"type": "adaptive", "display": "summarized"}`.